"Make a plan for this feature" is what Lena, a frontend developer, typed, and she got back a loose summary that she couldn't act on or check. She wants to know what to hand over and what to ask for.

Claude Academy's AI-native SDLC playbook gives a specific request for Claude Code plan mode, the mode in which Claude reads the codebase without changing anything. The engineer starts the session in plan mode, gives Claude the `intent.md` and the `spec.md` (the documents holding the change's intent and its specification), and asks for an implementation plan that names three things: the files that change, the order of the work, and the tests that prove it. Lena's request could read:

```text
Here are intent.md and spec.md. Write an implementation plan that names the files that change, the order of the work, and the tests that prove it.
```